**Q: Claude Code won't pick up my skill by itself. Do I just have to keep rewording my prompt until it notices?**

No. As long as the skill is user-invocable, you can run it yourself by typing a slash followed by its name, in the form `/skill-name`. A skill at `.claude/skills/deploy/SKILL.md`, for example, runs with:

```text
/deploy
```

This direct invocation doesn't rely on Claude deciding that the skill is relevant. It also works as a diagnostic step. When Claude Code doesn't recognize `/skill-name` either, the next thing to check is whether Claude Code refused the skill's name.